**What should I put in the prompt when I ask Cowork for a daily briefing?**

Tell Claude two things: how the briefing should be structured and what counts as urgent. Name your sources, then list the sections. In Cowork, Claude's workspace that connects to your tools, a prompt can look like this:

```
I need my morning briefing. Pull from Slack and Notion, and visit my team dashboard: https://metrics.acme-corp.com/ops-team
Structure it as:
- Urgent items from the dashboard (anything red or trending down)
- Slack threads where I'm mentioned — read the full threads for context
- Threads I'm not in but should probably know about based on my current tasks
- Tasks due this week and anything blocking them
```

Here "anything red or trending down" defines urgency. You can also ask who's involved in each urgent item, what's been discussed and what remains unresolved.